Smart Resize is the Orshot feature that resizes one design to every social format in a single call, and Claude can use it through the Orshot connector. The same connector lets Claude batch render personalized variations of a design. Orshot's listing in the Claude marketplace gives the example of certificates rendered for a list of names, where each variation is personalized for one name.